**I assumed that searching logs from eight or nine months ago in Bronto means restoring them from an archive first. Is that right?**

Not according to Bronto. In its Claude marketplace listing, Bronto describes itself as an observability data platform built for petabyte scale, and it claims sub-second search across 12 months of always-hot retention. "Always-hot" means the data remains directly searchable for that period. Bronto says there is no rehydration, the step of pulling archived data back into a searchable state, and no waiting on archives. Data from eight or nine months ago falls inside that 12-month window. These scale and speed figures are Bronto's own description of its platform.